**Getting readable review material into your bucket**

Your organization must review the Safety Cases that Anthropic sends for an Enterprise Frontier Safeguards workspace (beta, Claude Platform), so they need a way to reach your team. With the value **Not copied to your storage** in place, the only path is organizational access to the Safety Cases API. Choosing a bucket has Anthropic send Safety Cases and Transcripts there for your team to read. The choice isn't required and can wait until after setup. In the Claude Console it is labeled **Safety Case and Transcript storage**.